**I'd like to try BlockchainQuery with Claude, but I assume I have to pay for it and get an API key first. Is that how it works?**

No, neither step applies. The Claude marketplace listing for BlockchainQuery says that the plugin is provided as a free public good by the Pocket Network Foundation, and that its queries work without API keys or authentication. You have no key to obtain and no credentials to supply before Claude looks up blockchain data with it. The lookups run on Pocket Network's decentralized RPC (remote procedure call) infrastructure, which covers 60+ networks.